The `zoom-meeting-sdk-web` skill in the partner-built Zoom plugin names five common failure points for a custom Zoom meeting UI on the web. One is taking the wrong route, Video SDK instead of Meeting SDK Component View. Another is having no backend signature endpoint, and a third is the wrong password field, since Component View uses `password` rather than `passWord`. The remaining two are missing OBF/ZAK requirements for meetings outside the app account, and missing SharedArrayBuffer headers when higher-end meeting features are expected.